**Two places to retry a Claude Sonnet 5.6 refusal**

A developer who wants a second model to attempt a request that Claude Sonnet 5.6 refused can put the retry in the client or leave it to the server. Client-side retries use the SDK middleware or the application's own retry code. Letting the server do it is called server-side fallback, a beta feature limited to the platforms that support it. Its default routing needs two things together: the beta header `server-side-fallback-2026-07-01` and this field in the Messages API request body:

```json
"fallbacks": "default"
```